**Running the check from a Google Cloud project**

Wei, a data platform administrator, reaches Claude through Google Cloud (Anthropic managed). He wants to see whether his telemetry destination answers, and he authenticates with gcloud on his workstation instead of keeping an API key in his shell.

For this setup, the beta Test a Telemetry Destination endpoint of the Claude API is called through `claude.googleapis.com`, with a gcloud access token as the bearer credential:

```bash
curl https://claude.googleapis.com/v1/projects/$ANTHROPIC_GOOGLE_CLOUD_PROJECT/locations/global/claudeOrganization/invoke/v1/organizations/telemetry_destinations/$DESTINATION_ID/test \
    -X POST \
    -H 'Content-Length: 0' \
    -H 'anthropic-version: 2026-10-21' \
    -H "Authorization: Bearer $(gcloud auth application-default print-access-token)"
```

The URL names his project and the `global` location, and the endpoint path follows `claudeOrganization/invoke`. The POST has an empty body, and `DESTINATION_ID` is the ID starting with `tdst_`. One span named `anthropic.test` is sent without retries. Wei checks `result.type` for `success` or `failure` and waits 10 seconds before repeating the test, since a sooner request may receive 429.